**My cloud environment's setup script takes eight minutes. Is that a problem?**

*It installs several toolchains one after another and downloads one giant file. It does finish eventually.*

It is a problem for caching. A Claude Code cloud environment's setup script should finish within roughly five minutes. When setup takes longer, the environment isn't cached, so later sessions don't get the filesystem snapshot that lets them skip the script.

Two techniques bring the runtime down. Run independent installs in parallel by ending each with `&` and then calling `wait`. For a single download that won't fit in five minutes, such as your giant file, move it out of the setup script into a SessionStart hook that launches it in the background.